**How do I find out whether a new model makes our agent pricier or slower before committing to it?**

Measure it side by side. On Claude Managed Agents (beta), make a copy of the agent and leave the original alone for now. Set the copy up the way you intend the upgraded agent to be:

- the new model,
- your draft prompts,
- the model settings that you chose, such as `effort`, `speed` or `inference_geo`,
- the advisor that you chose, if the agent has one (an advisor is a second model that the agent consults).

Run your typical tasks on both agents, then compare three things: the results, the cost and the latency. Update the original only after you've seen that comparison.